**New here. I never set `perf_fields`, yet my hillclimb report lists things like `in_tokens` and `latency_s`. Where did they come from?**

They are built into the renderer. `perf_fields` is the optional top-level list in a `hillclimb/v2` `state.json` that says which runtime fields the eval report should surface. When the list is absent, the renderer falls back to a default set of six:

- `cost_usd`
- `in_tokens`
- `out_tokens`
- `web_searches`
- `tool_calls`
- `latency_s`

These runtime fields are separate from `metrics`, the required list of what each example is graded on. The default set applies when `perf_fields` is missing, so supply your own entries, each shaped `{ id, label?, unit? }`, if you want a different selection.